"How long does the agent actually work after a guest asks to move a booking?" A developer of a hotel concierge app on Claude Managed Agents tried to answer that by timing the HTTP call that delivers the guest's message, and the numbers looked far too small.

OpenTelemetry tracing separates the request from the agent's work. A span is one step in a trace. A Managed Agents session has a span for each Sessions API request and an `anthropic.session.turn` span for each agent turn. When a request starts a turn, the turn span is a child of that request's span, and it can keep running after the request's server span has ended. The developer should therefore read the duration of `anthropic.session.turn`, found under the `anthropic.sessions.events.send` server span, to measure the agent's work.